Priya has just joined a nonprofit as its part-time webmaster. She wants Claude Code to work with the organization's Hostinger account, and her first question is how Claude gets access: does she log in somewhere, or supply a key?

The Hostinger Connector plugin, listed in the Claude marketplace, supports both routes. The first is a browser sign-in using OAuth, which happens the first time she uses the plugin. The alternative is to set a `HOSTINGER_API_TOKEN`, a token that she obtains from hPanel. She needs only one of the two. Either way, the plugin connects Claude to Hostinger's remote MCP server, so authentication involves no local server, Node.js or npm on her computer.